**`RefusalFallbackMiddleware` (PHP): one extra removal, streaming only**

`RefusalFallbackMiddleware` retries refused requests on fallback models in the PHP SDK for Claude, and it is in beta. Before sending, it strips `fallback` blocks, the handover markers, from history. In a turn that has one, it also drops unanswered `tool_use` blocks, provided the request is streaming. That is the limit of its cleanup. Other blocks from before the last handover, such as thinking blocks, `connector_text`, and any `server_tool_use` without a result, are yours to omit.